**A Claude Code key combination that needed no terminal config**

Users of Kitty, Ghostty, WezTerm and iTerm2 were spared a configuration step on January 7, 2026, when Claude Code 2.1.0 shipped. A key combination began working in those terminals out of the box, with no edits to terminal config files required. The combination covered by this change was Shift+Enter.